The Didit MCP server, the Model Context Protocol server behind the Didit plugin in the Claude marketplace, verifies the identities of individual people. Its listing names three methods for this work: ID checks, biometric liveness and face matching. These methods are part of the identity and fraud stack that, according to the listing, Claude can reach over natural language.